The weekly usage limit on the Claude Pro plan resets at a fixed time each week, and that time is assigned to the account. The reset day and time don't move according to when the subscriber starts using Claude or when the subscription began. Each cycle grants the full weekly allowance. Settings > Usage shows the next reset time.